Kwame, a platform engineer, needs one company-wide file that confines Claude Code's shell commands, limits them to the internal Git and package servers, and keeps them away from a few credentials.

A `managed-settings.json` policy that requires Bash sandboxing does this. This example sets a managed list of allowed hosts and denies two credential paths and one environment variable:

```json
{
  "sandbox": {
    "enabled": true,
    "failIfUnavailable": true,
    "allowUnsandboxedCommands": false,
    "autoAllowBashIfSandboxed": false,
    "enableWeakerNestedSandbox": false,
    "enableWeakerNetworkIsolation": false,
    "allowAppleEvents": false,
    "allowNestedUserNamespaces": false,
    "allowNewRepositories": false,
    "filesystem": { "disabled": false },
    "network": {
      "allowManagedDomainsOnly": true,
      "allowedDomains": ["git.example.com", "packages.example.com"],
      "allowAllUnixSockets": false,
      "allowLocalBinding": false
    },
    "credentials": {
      "files": [
        { "path": "~/.aws/credentials", "mode": "deny" },
        { "path": "~/.ssh", "mode": "deny" }
      ],
      "envVars": [{ "name": "GITHUB_TOKEN", "mode": "deny" }]
    }
  }
}
```

Kwame replaces the hosts and credential entries with his own and starts with one test computer per platform. Under this policy, Claude Code exits at startup on native Windows, and on Linux or WSL2 without `bubblewrap` or `socat`. Bash sandboxing isn't a security boundary.